A film festival's developer removed the approval handler from a screening-schedule agent after giving its toolset this configuration, assuming that nothing would ever need a human again:

```json
{
  "type": "agent_toolset_20260401",
  "default_config": { "permission_policy": { "type": "auto" } },
  "configs": [
    { "name": "web_fetch", "enabled": false },
    { "name": "web_search", "enabled": false }
  ]
}
```

Some runs now sit still. In Claude Managed Agents (beta header `managed-agents-2026-04-01`), a permission policy governs whether a tool call may proceed, and `auto` does not promise that calls never pause. When `auto` makes no determination, the tool-use event arrives with `"evaluated_permission": "ask"`, exactly as it would under `always_ask`, and the call waits for the client's answer.

The handler has to return. It posts a `user.tool_confirmation` event to `/v1/sessions/$SESSION_ID/events`, with the paused event's `id` as `tool_use_id` and `result` set to `allow` or `deny`. With no one watching the run, the answer is `deny`.